Headers and the request id of a Claude API call are read from the HTTP response. To receive that response in the Anthropic C# SDK, the call chain gains one extra member, and its position is right behind the client variable. The parameters passed to `Messages.Create` are written as in any other call. The extra member is `WithRawResponse`.

```csharp
var parameters = new MessageCreateParams
{
    Model = "claude-opus-5-6",
    MaxTokens = 1024,
    Messages = [new UserMessageParam { Content = "Hello" }],
};

using var response = await client.WithRawResponse.Messages.Create(parameters);
```